**Where a skill's output and name show up in a Claude Agent SDK session**

After running a skill (a capability packaged as a `SKILL.md` file), a developer needs to know where to collect what it produced. When the run goes well, the output, such as the findings from a security scan, is the text of the message that ends the run: a result with the subtype `success`. To see the skill's name listed in the session, look at the init message instead, where the Claude Agent SDK reports it in the `slash_commands` array.